Sensitivity label blocking in Claude for Excel, PowerPoint, Word, and Outlook helps prevent accidental use of documents and email that carry a Microsoft Purview label the organization blocks. It does not stop a person who deliberately works around it. For example, text that a user pastes or types is not covered. The setting is available on Enterprise plans for members signed in with a Claude organization account, and it should not replace the organization's own access controls.